**The one call in a bakery app that never retried**

A bakery's pre-order assistant makes nearly all of its Claude API calls through the SDK. The exception is an undocumented path, which a developer reached with separate networking code. When the shop's connection hiccups, that call gives up at once, because the retry behavior configured on the client never touches it.

The client in the Anthropic TypeScript SDK has methods named after HTTP verbs, `client.get` and `client.post` among them, meant for endpoints that aren't documented. Each takes a path, plus options such as `body` for the payload and `query` for the query arguments:

```typescript
await client.post("/some/path", {
  body: { some_prop: "foo" },
  query: { some_query_arg: "bar" }
});
```

Requests sent this way respect the client's options, retries included. Moving the odd call to `client.post` puts it under the same settings as the app's other requests.